**Is a missing sessions token always my script's fault?**

*Log from my Managed Agents self-hosted worker says `the work item carried no sessions token`. I assume I broke something.*

Not necessarily. The line means that the per-session `secret`, which a session with memory stores needs, never reached the worker, and there are two ways that happens. Your spawn script may not have forwarded it into the sandbox. Alternatively, memory on self-hosted environments isn't enabled for your organization.

Either way the work item fails. In the Go SDK the same error is called `ErrSessionMemoryNoToken`. Start by forwarding `ANTHROPIC_WORK_SECRET` into the sandbox, and contact support if a worker that polls and runs in one process still logs the line.